Enforcing policy on each tool call that an agent makes, and getting OpenTelemetry traces and audit events into Google Cloud Observability, are two needs addressed in the Anthropic and Google Cloud webinar "Claude on Google Cloud: Monitoring and Securing Agents at Scale." Its description credits both to one toolkit, whose hooks and permission layers allow the enforcement and which emits the traces and audit events. That toolkit is Anthropic's Claude Agent SDK.